# Review Notes: A Form Mode Elicitation That Trusts Too Much

**Change under review.** A Model Context Protocol (MCP) server adds a form mode elicitation, in which the server requests structured data from the user through the client and supplies a JSON schema for validating the response. The form has two fields, an email address and an API key. The server looks up the account that matches the submitted email and uses the response unchecked. The comments below follow the 2026-07-28 MCP specification.

**Blocking: the email field is used as identity.** Servers **MUST NOT** rely on client-provided user identification without server verification, because it can be forged. Treating input such as "I am joe@example.com" as authoritative is the specification's own non-normative example of incorrect behavior. Its example of correct behavior is to rely on MCP authorization to identify the user, and servers **SHOULD** follow the MCP security best practices. Asking for an email address in a form is not categorically prohibited; the defect is accepting it as proof of who the user is.

**Blocking: the API key field.** Sensitive information such as passwords and API keys **MUST NOT** be requested via form mode. Remove the field. Interactions involving such secrets **MUST** use URL mode, which directs the user to an external URL so that the data does not pass through the MCP client.

**Should fix: no validation on receipt.** Servers **SHOULD** validate that the data they receive matches the schema they requested. Clients have a parallel recommendation and **SHOULD** validate all responses against the provided schema. These are two separate recommendations, one for each side, so add the server check here.